**`hookSpecificOutput` in Claude Agent SDK hooks**

`hookSpecificOutput` is the part of a Claude Agent SDK hook callback's return object that controls the current operation. The fields inside depend on the hook event type: a `PreToolUse` hook sets `permissionDecision` there, for example, and a `PostToolUse` hook sets `additionalContext`. SDK callback hooks, in Python and TypeScript, use the same JSON output format as Claude Code shell command hooks.

```python
return {
    "hookSpecificOutput": {
        "hookEventName": input_data["hook_event_name"],
        "permissionDecision": "deny",
        "permissionDecisionReason": "Cannot modify .env files",
    }
}
```